A drone-survey company runs its backend on AWS and has two wishes: agents that run in managed sandboxes, and a service that Anthropic itself operates. Its typical Messages request is about 24 MB.

Claude Platform on AWS matches both. It is the Anthropic-operated route to Claude through AWS, distinct from Amazon Bedrock, which is partner-operated. Claude Managed Agents is available on it, and the Agents, Sessions, and Environments APIs that serve Managed Agents are in beta. Messages and Token Counting requests can be up to 32 MB, so 24 MB fits, whereas Bedrock's 20 MB limit would not allow it.

Logging needs one adjustment. Responses from Claude Platform on AWS carry an AWS request ID in `x-amzn-requestid` alongside the standard `request-id` header, so the company can record both. Feature availability varies by platform, and the platform's own page lists features and current limits.